`getSessionMessages()` reads a session's conversation history from the session's transcript file. It was added to the Claude Agent SDK for TypeScript in version 0.2.59, with pagination through two options, `limit` and `offset`. Version 0.2.69 improved the function's memory usage for large sessions with compacted history. A later release, 0.2.89, added the `includeSystemMessages` option, which optionally includes system messages in the history that the function returns.